A beekeeping-supplies wholesaler tried out a pollen-forecast feed for one season and now wants the network rule that it gave Claude gone. Its developer works in Python and has an Enterprise Admin API key with the `write:claude_tag` scope.

The rule is a domain entry in a Claude Tag Bundle, and the Claude Tag API (beta, Claude Enterprise organizations only) removes it with `delete`. The entry's `apr_` ID goes first, and the Bundle's `capp_` ID goes in `bundle_id`:

```python
client = anthropic.Anthropic()

deleted = client.beta.organization.claude_tag.bundles.domains.delete(
    "apr_01Tk7mWb4XcQ9dF2yLs8Vn3e",
    bundle_id="capp_011CZkZjLP1cWxj5EtMmdgbq",
)
```

Removal doesn't guarantee that Claude loses the feed. Whether the entry allowed or blocked, deleting it can widen Claude's access, because the environment (Claude's sandbox) might allow requests that the entry stopped. The API also can't delete read-only entries.